**I'm new to this plugin. Could you walk me through what happens, start to finish, when my PowerPoint template gets turned into a skill by ppt-template-creator?**

The ppt-template-creator skill in Anthropic's anthropics/financial-services repository follows seven steps:

1. You provide the template, as a .pptx or .potx file.
2. The template is analyzed to extract its layouts, placeholders and dimensions.
3. The `skill-creator` skill initializes the new skill's structure.
4. The .pptx is copied to `assets/template.pptx`.
5. SKILL.md is written with the PowerPoint-specific details.
6. A sample presentation is generated to validate the skill.
7. `skill-creator` packages everything into a .skill file.

Your part is the first step. The sample deck in step 6 serves as a validation check, and the actual deliverable is the packaged skill from step 7.